**MCP tunnels and zero data retention**

MCP tunnels on Claude Platform, which carry encrypted traffic from Anthropic to private Model Context Protocol (MCP) servers, are not eligible for zero data retention (ZDR). The feature is a research preview. Its security model sets out the data-flow boundary and the subprocessor details: Cloudflare provides the outbound transport and acts as a subprocessor for the preview, receiving connection metadata while being unable to read MCP request or response payloads.